`putAdditionalQueryParam()` adds an undocumented query parameter on the builder of a params class in the Anthropic Java SDK, such as `MessageCreateParams`, and `_additionalQueryParams()` reads it from the built object. Two sibling pairs work the same way for Claude API requests:

| Builder method | Accessor on the built object |
|---|---|
| `putAdditionalHeader()` | `_additionalHeaders()` |
| `putAdditionalQueryParam()` | `_additionalQueryParams()` |
| `putAdditionalBodyProperty()` | `_additionalBodyProperties()` |

All three `putAdditional` methods should receive trusted input data only, for security reasons.